**`openApp`, `appArgs` and `autoOpen` in MCP Inspector deep links**

These three parameters extend an MCP Inspector deep link so that it lands on a rendered MCP App, a tool that carries UI. `openApp` names the tool. `appArgs` supplies arguments as base64url-encoded JSON, merged over the tool's schema defaults. `autoOpen` fires the tool call automatically, and for that reason it must carry the per-launch session token, the same mandatory gate as `autoConnect`.

```
http://127.0.0.1:6274/?serverUrl=<url>&autoConnect=<token>&openApp=<toolName>&appArgs=<base64url(JSON)>&autoOpen=<token>
```